**Setting up monitoring. At what share of cached input should an alert fire for a Claude agent?**

Put the alert at about 80%. When an agent loop reads less than that share of its input from the prompt cache, something is probably breaking the cache and is worth tracking down.

For reference, over a full day of real traffic the median agent loop read 84% of its input from the cache. The top 10% of loops reached 94% or more, whether or not they were coding agents. Deep in a task, a well-built loop pays full price on under 1% of its input.